**I keep worrying someone will click my "start" button before the Zoom Cobrowse SDK is ready. How does the sample page deal with that?**

The complete customer example in the Zoom plugin's Cobrowse get-started guide ships the button disabled and labelled "Loading...". Only after `ZoomCobrowseSDK.init` succeeds does it enable the button and relabel it "Start Support Session". It also saves the session in a `sessionRef` variable so the click handler can reach it. Condensed:

```javascript
// <button id="cobrowse-btn" disabled>Loading...</button>
let sessionRef = null;

ZoomCobrowseSDK.init(settings, function({ success, session, error }) {
  if (success) {
    sessionRef = session;
    document.getElementById("cobrowse-btn").disabled = false;
    document.getElementById("cobrowse-btn").innerText = "Start Support Session";
  }
});
```

On click, the handler fetches the JSON Web Token from your server and calls `sessionRef.start({ sdkToken: token })`, all inside a try/catch that logs "Failed to start session:" on error.